# Decision Guide: WebSockets or Webhooks for Zoom Events

Zoom events can reach an application over a persistent WebSocket connection or by webhook delivery. The Zoom plugin, a partner-built Claude plugin in the anthropics/knowledge-work-plugins repository, closes its WebSockets preflight runbook with a guardrail for this choice. It reduces to two questions.

**Does the use case need persistent low-latency delivery?** If it does not, the runbook says webhook delivery may be simpler to operate.

**Can the team own connection lifecycle monitoring and reconnect behavior?** The runbook says to choose WebSockets when the answer is yes.

To answer the second question, look at what the runbook asks of a WebSocket service at runtime. The service should reconnect with backoff, which means waiting between attempts to restore a dropped connection. It should handle heartbeat, or ping-pong, messages along with connection lifecycle events. Where multiple workers run, it should prevent duplicate consumers of the events.

The runbook also sets expectations for the code that processes what arrives:

- **Ordering.** Any assumption about the order in which events arrive should be handled carefully.
- **Idempotency.** Event handlers should be idempotent, so that processing the same event twice has the same effect as processing it once.
- **Logging.** Event IDs and delivery timestamps should be logged.

A team that needs persistent low-latency delivery and can take on monitoring and reconnection fits the runbook's case for WebSockets. A team without that latency need has reason to consider webhooks.